The `disable_parallel_tool_use` setting lives inside the `tool_choice` object of a Claude Messages API request. Set to `True` alongside `"type": "auto"`, it asks for at most one tool call in each turn. A `get_weather` round trip in the Anthropic Python SDK passes it on the first request and again on the follow-up, and reads a single `tool_use` block:

```python
response = client.messages.create(
    model="claude-opus-5-6",
    max_tokens=1024,
    tools=tools,
    tool_choice={"type": "auto", "disable_parallel_tool_use": True},
    messages=messages,
)
tool_use = next(block for block in response.content if block.type == "tool_use")
```